**When an Owner can't turn Claude Tag on**

Sometimes Claude tells Slack users that a Claude admin can turn Claude Tag back on in admin settings, yet the Owner who tries finds that the **Enable Claude Tag in Slack** switch won't turn on. The reply is misleading in that situation, because a compliance configuration on the Claude organization is what blocks Claude Tag. Hovering over the switch confirms the cause by displaying "Your organization's policy doesn't allow changing this setting."